**The agenda thread for the MCP Auth IG Call**

The agenda thread is how presenters get time on the Auth IG Call, the biweekly meeting of the Model Context Protocol (MCP) Authorization Interest Group. A facilitator opens it in the `#auth-ig` Discord channel ahead of every call. Anyone may reply to request a slot, and the reply should give three things: the topic, the ask (feedback, decision or awareness) and the time needed. Facilitators then settle the agenda and distribute time slots before the call begins.